**Installing dependencies for the cloud threads of a Claude Code project**

To have packages ready in a project's cloud threads, place the install step at the environment level. On Anthropic-hosted infrastructure that means the cloud environment's setup script; on self-hosted infrastructure it means a hook defined in the settings of the runner host. The option to avoid is a SessionStart hook in the repository's `.claude/settings.json`, because Claude Code doesn't run repository hooks from that file in a project's cloud threads.